**Choosing `mandatoryDenySearchDepth` in Anthropic Sandbox Runtime**

Anthropic Sandbox Runtime (srt) always blocks writes to certain names. The files are `.bashrc`, `.bash_profile`, `.zshrc`, `.zprofile`, `.profile`, `.gitconfig`, `.gitmodules`, `.ripgreprc` and `.mcp.json`. Listed with the directories are `.vscode/`, `.idea/`, `.claude/commands/`, `.claude/agents/`, `.git/hooks/` and `.git/config`. On Linux, the `.git` file of a working directory that is a worktree or submodule is blocked too: it can be read but not changed, moved or removed.

On Linux, srt finds these names in subdirectories of allowed write paths by scanning with `ripgrep`, and `mandatoryDenySearchDepth` sets how deep the scan goes.

- **Keep the default of `3`** when dangerous files lie no deeper than `a/b/.bashrc`, and dangerous directories or a repository's hooks and config no deeper than `a/.vscode`, `a/.claude/commands` or `a/.git/hooks`.
- **Raise it, up to `10`,** when they are nested further. Higher values protect more and run slower.
- **Lower it, down to `1`,** knowing that deeper paths go unprotected. Files in the working directory (depth 0) are protected at any setting.

```json
{
  "mandatoryDenySearchDepth": 5,
  "filesystem": {
    "allowWrite": ["."]
  }
}
```

Several behaviors of the scan bear on the choice. Ignore files (`.gitignore`, `.ignore`) hide nothing from it, and it denies whole any directory of the user's own that it cannot read. A dangerous directory other than a repository's hooks is seen only if it directly holds a file, so below the working directory an empty or not-yet-existing one can be filled. For a repository without a `hooks` directory, an empty file stands in its place while a command runs, which prevents `git init` from being run there again and a hook from being installed.